Before asking his director to approve a new tool, an HR operations analyst named Tobias has to list exactly what comes in the package. He is looking at Employment Legal, a plugin in the Claude marketplace, and wants the component names for his memo.

The listing's "What's included" area names six skills and one agent. Two skills concern the practice profile: cold-start-interview handles setup, and customize changes one thing later. Two concern international growth: expansion-kickoff starts planning for a new country, and expansion-update refreshes a project's status. The handbook-updates skill compares a proposed handbook change with the current version, while hiring-review checks offer letters and restrictive covenants. The agent is leave-tracker, which runs weekly and monitors open employee leaves that carry hard legal deadlines. Tobias can group his memo the same way: setup, expansion, handbook, hiring and leave.